A municipal parks department is approving a purchase order for a trail-information chatbot built on the Claude API. The form has a box labeled "most this can cost in one month," and the developer has been estimating it by multiplying visitor counts on a notepad.

The platform already has a figure for that box. A spend limit is the maximum monthly cost for an organization's API usage. It is part of the usage tier, the level that the organization is placed on automatically, and the API enforces it. To see it, the developer opens the Spend limits page in the Claude Console:

`https://platform.claude.com/spending/spend-limits`

Her notepad estimate still helps predict typical use, while the Console page gives the allowed maximum. She should not confuse it with the Rate limits page, which covers requests and tokens per minute. If the monthly maximum proves too low, higher limits can be requested.